**I rolled back a plugin, then uploaded a fix. Why are members still on the old version?**

*Through the Claude Plugins API I set `served_version_id` to an earlier version as a stopgap. I figured that was temporary and my next clean upload would take over by itself.*

The rollback was not temporary. Setting `served_version_id` to make an earlier version the served version, the one members receive, pins the plugin permanently. With a pinned plugin, your fixed version is served only when someone explicitly chooses it, so uploading it is not enough. Check the fixed version's content scan, and once it reads `pass` or `warn`, set `served_version_id` to that version. This rollback route is available for organization-owned plugins in a `manual` marketplace.